A travel company's itinerary planner was limited to two second opinions from a stronger model, yet the logs show four within one long turn. The planner uses the advisor tool in the Claude Messages API (beta header `advisor-tool-2026-03-01`), in which an executor model consults an advisor model, and its tool definition has `"max_uses": 2`. It also continues long turns with a resumption token, part of the Resumable Messages beta.

Those two settings together explain the logs. Normally `max_uses` limits advisor calls across the entire turn, even when the turn spans several requests. When a turn is resumed with a resumption token, the limit is applied to each request separately. The first request could make two calls and the resumed request two more. A developer who combines the advisor tool with resumption tokens should treat `max_uses` as a per-request figure and expect that the turn's total can exceed it.